The authorization server sets the limits on access under workload authorization grants, the beta feature that gets per-agent OAuth tokens in self-hosted Claude Managed Agents. By default, any caller with a role on your self-hosted server can create agents and vaults, and so can choose the scope. A rule on the authorization server that is wider than one agent admits other agents as well.